`OTEL_LOGS_EXPORTER` controls export of the server log in self-hosted Claude Managed Agents 0.20.0, whereas release 0.18.0 ignores it. A value that had no effect on 0.18.0 therefore takes effect after the upgrade. Unset the variable unless you want to export the server log. With the value `otlp`, the log goes to your OpenTelemetry collector, and its lines can identify people, so check for that value before starting 0.20.0.